**`usage.fallback_credit.status` says `redeemed` on my beta Claude Messages API retry, but the cost didn't seem to move. Did the credit fail?**

No, `redeemed` is reported even when the resulting shift is zero because there was nothing to move. The `status` object tells you whether the fallback-credit reprice was applied to that response's billing after you sent a `fallback_credit_token` from a refusal. It has two forms, told apart by `type`.

With `"redeemed"`, the retry is billed as if the conversation had been on the retry model all along. With `"not_applied"`, no reprice took place, and a `reason` field explains why. A failed redemption would look like this:

```json
{"status": {"type": "not_applied", "reason": "expired"}}
```